Having opened a live connection to a Zoom meeting's media, Jonas, a student building a captioning project, asks how to request only the streams he wants and how to tell incoming messages apart.

The Zoom plugin's guide "Retrieve Meeting Details and Subscribe to Events" shows this in its quick-overview code for RTMS, the real-time media WebSocket. Once the socket `ws` opens, the client sends a subscribe message naming media types. It then parses every incoming message as JSON and switches on `message.type`.

```javascript
ws.on('open', () => {
  ws.send(JSON.stringify({
    type: 'subscribe',
    mediaTypes: ['audio', 'transcript', 'chat']
  }));
});

ws.on('message', (data) => {
  const message = JSON.parse(data);
  switch (message.type) {
    case 'transcript':
      console.log(`📝 Transcript: ${message.data.text}`);
      break;
  }
});
```

Only one case appears above; the guide's full switch handles five: `audio`, `transcript`, `chat`, `participant_joined` and `participant_left`.